An adapter, in Claude Platform's hillclimb eval reporting, is the first of two stages. It reads the run directory, whatever layout that directory has, and hands its result over as `state.json`. The second stage, the renderer, takes that file and produces `report.html`. Nothing else passes between the two: `state.json` is the single handoff, and its contents are defined by version 2 of the hillclimb state schema.